Knowing both the total space and the space left lets Claude Haiku 4.5 and Claude Sonnet 4.5 pace long tasks without guessing. The Claude API supplies the total through a `<budget:token_budget>` tag placed in every request's system prompt, and supplies the remainder through a `<system_warning>` tag after each tool call. Developers do not write either tag, since the API inserts them automatically, and no other model receives them. This mechanism is named context awareness. Anthropic-operated platforms have retired Claude Sonnet 4.5; partner platforms follow their own schedules.